Priya's analytics team uses Claude through Google Cloud, and she wants Claude Code to go through the team's relay server. She searches for environment variables containing "Agent Platform" and finds none.

Google Cloud's Agent Platform is Google Cloud's Claude endpoint, formerly Vertex AI, and its Claude Code variables keep the `VERTEX` spelling. These two select the rawPredict gateway format:

```bash
export ANTHROPIC_VERTEX_BASE_URL=https://gateway.example.com
export CLAUDE_CODE_USE_VERTEX=1
```

Claude Code calls `:rawPredict` and `:streamRawPredict`, along with `count-tokens:rawPredict`, which is optional for the gateway. Priya's server, acting as the LLM gateway, has three things to forward unchanged: the `anthropic-beta` request header, the `anthropic-version` request header, and the `anthropic_version` request body field. Because this format uses both headers and a body field, she checks the header rules and the body handling separately.